**Calling Get IP Allowlist with curl**

Get IP Allowlist, the Claude API's beta endpoint for reading an organization's IP allowlist, can be called from the command line with curl:

```bash
curl https://api.anthropic.com/v1/organizations/ip_allowlist \
    -H 'anthropic-version: 2026-10-21' \
    -H 'anthropic-beta: admin-ip-allowlist-2026-10-22' \
    -H "Authorization: Bearer $ANTHROPIC_API_KEY"
```

The `anthropic-version` header is optional. The `anthropic-beta` header is required, and omitting it results in `404`. The credential goes in the `Authorization` header as a bearer value. The endpoint serves Claude Enterprise and Claude Console organizations, not those managed through a cloud provider.